**Decision guide: how tightly to scope folders in Claude Desktop on 3P**

An administrator deploying Claude Desktop on third-party (3P) decides where users may attach workspace folders, the folders in which the agent reads and edits files. The control is `allowedWorkspaceFolders` in the managed configuration.

**Should users have the freedom of standard Claude Desktop?** Leave the setting unset. They can attach folders they have OS-level access to, although the Claude tab turns down protected ones such as `~/.ssh` and the data folder of the app itself.

**Should work stay in known places?** List roots. Under the value below, a folder is attachable only if it lies inside one of the two paths.

```json
["~/Documents/Claude", "/Volumes/Shared/Projects"]
```

**Is the home folder an acceptable root?** Avoid it, along with any parent such as `/Users`. Credentials and shell startup files live there, and Claude can read a listed folder regardless of its `mode`. Marking the home folder `ro` stops changes in Claude tab tasks only; it doesn't stop them in Code sessions. Choose a working folder like `~/Documents/Claude`.

**Will people run Code sessions?** Then consider the platform, because shell commands answer to the Code sandbox alone. Where the sandbox is in effect, commands can't alter most files outside the roots but can still read them. Set `blockReadsOutsideWorkingDirectories` to hide the locations that it covers. On Windows devices and on hosts missing the sandbox dependencies, the allowlist doesn't confine shell commands, `blockReadsOutsideWorkingDirectories` hides no files from them, and approval is required for only some commands.